# Architecture decision record: no second HTTP stack for undocumented endpoints

**Status:** accepted (illustrative project).

**Context.** Our PHP service talks to the Claude API through the Anthropic PHP SDK. One feature needs an undocumented endpoint, and someone proposed calling it with a separate HTTP client and hand-built headers.

**Decision.** The call goes through the SDK's `request` method:

```php
$client = new Client();

$response = $client->request(
    method: 'post',
    path: '/undocumented/endpoint',
    query: ['dog' => 'woof'],
    headers: ['useful-header' => 'interesting-value'],
    body: ['hello' => 'world']
);
```

**Reasons.**

- `$client->request(...)` keeps authentication, retries and other client features, all of which a separate client would force us to rebuild.
- Our application registers an OpenTelemetry tracer provider, which is the condition under which the SDK emits a span for each request it sends. Requests the SDK sends stay within that tracing.

**Scope.** The raw method is reserved for undocumented endpoints. If a regular method only lacks a parameter, developers add it with `extraQueryParams`, `extraBodyParams` or `extraHeaders` inside `RequestOptions::with()`, which apply to any endpoint.

**Caution on headers.** A value passed as `RequestOptions::with(extraHeaders: ['my-header' => 'value'])` is strong enough to override a header that the SDK sets by default, so reviewers check names for accidental collisions. The override is not universal, because certain headers are exceptions. One example is `Authorization`: with a token from Workload Identity Federation or a CLI sign-in, the SDK sets that header itself, so code must not count on replacing it through `extraHeaders`.